"My freelance illustrator says the payment company already sends her a tax form. Do I still have to send one?" asks the owner of a small board game publisher.

Claude, running the tax-season-organizer skill from Anthropic's Small Business plugin, does not settle that question. The skill's connector query guide says PayPal issues its own 1099-K to any recipient who receives USD 600 or more in goods and services payments. It says Stripe likewise issues 1099-Ks to contractors above the threshold. The 1099-K comes from the payment processor, whereas a 1099-NEC would come from the business.

The skill has Claude flag the 1099-K in its output and defer the decision. The accountant determines whether the publisher must also issue a 1099-NEC or can rely on the processor's 1099-K. The plugin's README states that it does not provide tax advice.